**`usage.server_tool_use`**

`usage.server_tool_use` reports request counts for web search and web fetch in a Claude Managed Agents session. It is one member of the session object's `usage` object, which also carries the token counts, `list_cost` and `active_seconds`. Because `usage` is cumulative, the counts cover the session so far rather than a single turn. Fetching the session by ID returns the object that contains them.